To let Claude work with webpages in a browser that your application runs, put a single entry in the `tools` array of your Messages API request and leave out any `name` field. This Python SDK example does so with `claude-opus-5-6`:

```python
client = anthropic.Anthropic()

response = client.messages.create(
    model="claude-opus-5-6",
    max_tokens=2048,
    messages=[
        {"role": "user", "content": "Open example.com/docs and list its links."}
    ],
    tools=[{"type": "browser_toolset_20260801"}],
)
```

The entry's type, `browser_toolset_20260801`, is what switches on the browser use tool.